A business school student writing about home care staffing wants to describe what happens when a night-shift worker phones in sick and everything is handled by hand.

Anthropic's case study on Zingage, a Claude-powered AI agent platform for home care, describes how this went before Zingage. A manager had to wake up and manually check the electronic medical record (EMR) for available replacements. The manager then called ten caregivers one by one, got seven voicemails, and documented the entire process for Medicaid compliance. Zingage CEO Victor Hunt put a price on the arrangement: "Agencies had managers sleeping next to their phones, running five-person on-call rotations costing $300K or more per year just to fill last-minute call-outs." The student should credit the cost estimate to Hunt.